**Postmortem: Run History Lost After a Cowork Scheduled Task Was Deleted**

*Summary.* In this illustrative case, a user in a Claude Enterprise organization deleted a Cowork scheduled task that ran in the cloud. A week later, an engineer wanted the transcripts of its past runs to compare their output with a replacement task, and the Compliance API returned none of them.

*What happened.* While the task existed, each run appeared as a remote session (a session in the cloud), and its `scheduled_task_id` field named the task. Removing a task also removes the sessions that its runs started. The Compliance API cannot restore a deleted remote session.

*Why nobody noticed.* The team's monitor read the Activity Feed, which has no record of a user creating, editing, or deleting a scheduled task. An inventory check was impossible too, since no Compliance API endpoint lists Cowork scheduled tasks. Both gaps apply equally to Claude Code cloud scheduled tasks, formerly called routines.

*A related gap.* The team asked whether its Claude Code cloud scheduled tasks were better covered. They are usually not captured at all. Each run is a Claude Code cloud session, which executes on cloud infrastructure instead of the user's machine, and the Compliance API captures such a session only if it belongs to a project in the new projects experience, where coverage is in beta.

*Action.* Export content that must be kept before it is deleted. The same rule covers the other unrecoverable categories: chat content that users delete in claude.ai, content hard-deleted through the Compliance API, and content that the organization's retention policy removes.